If a command should run in Claude Code right after you send a prompt but before Claude has processed it, attach a hook to the UserPromptSubmit event. For the moment Claude completes its response, the event is Stop. For the moment Claude sends a notification, the event is named Notification. A need that matches none of these three may still be covered, because Claude Code offers many hook events beyond the common ones.